An organization that wants Claude Platform or Claude Enterprise to use a key held in its own Azure vault needs the feature called customer-managed encryption keys, or CMEK, configured with Azure Key Vault. The work starts in Azure, where the key is created and Anthropic is granted access, and it ends in Claude, where the key is added. Claude Code can help with the configuration through this prompt:

```text
/claude-api help me configure a customer-managed encryption key with Azure Key Vault
```